Any Entra app registered with `brk-multihub://pivot.claude.ai` can be asked for tokens by a manifest that someone sideloads. Admins narrow that opening before adding the URI, although some sideloading methods may remain possible. Outlook is handled by removing the My Custom Apps role. In Excel, PowerPoint, and Word, Office Store access is switched off once the add-in is deployed, followed by a check that it's still visible to members. This sideloading restriction opens the Microsoft sign-in setup for Claude for Microsoft 365.